The managing partner of an accounting firm, Ingrid, worries that a casual request to Claude from a junior might cancel a gym client's membership billing by mistake. She asks what stands in the way.

The Numbers Game – Square plugin has two safeguards for changes inside Square. The first is a preview: creating a customer or an invoice, cancelling an invoice, and starting, changing or cancelling a subscription are always shown as a preview first, and they happen only after the user confirms. The second is access level. A firm viewer cannot change anything, and neither can anything be changed for a company that is set to read-only. Ingrid can rely on the confirmation step for staff who make changes, while a junior who is a firm viewer is unable to alter the gym's subscriptions at all.